**Q: A colleague says our forward proxy belongs permanently under `mcpServers` in the MCP tunnel Helm chart's egress policy. Seems odd, since it isn't an MCP server. Who's right?**

You are. For a running Claude Enterprise MCP tunnel stack, the forward proxy's entry under `networkPolicy.egress.mcpServers` is temporary. Its lasting place is `networkPolicy.egress.anthropic`, which receives the proxy's IP ranges and port.

Move it once the tunnel client's `doctor` check shows that every pod connects to Anthropic through the forward proxy, and no earlier, because the move ends the pods' direct route to Anthropic. When you edit `mcpServers` in `values.yaml`, take out the forward proxy's entry alone and leave the other entries as they are. Then apply the change to the running stack.